Autodesk Product Help, a plugin on the Claude marketplace, lists three benefits for its MCP server. The listing says the server supports natural language queries, that it accelerates onboarding, and that it provides "a reliable foundation for intelligent agents built on authoritative Autodesk product documentation." These are the listing's own claims about the Autodesk Product Help MCP Server.